**Q: How should I write the path prefix for a Google Cloud service account key that Claude Code sessions use through the self-hosted Agent Proxy? And does it fence in BigQuery too?**

The prefix must name the bucket or project and end in `/`. Uploads need a prefix of their own, so a key that both accesses a bucket and uploads to it needs two:

```
/storage/v1/b/<bucket>/
/upload/storage/v1/b/<bucket>/
```

On BigQuery, don't treat the prefix as a data boundary: a prefix doesn't limit the data that a BigQuery job reaches. Check the prefix when a call with the key gets a 403 whose body starts with `request refused by the agent proxy, not by Google:`.